# How to request a first draft with `/legal-clinic:draft`

These steps apply to students using the draft skill in the legal-clinic plugin from Anthropic's claude-for-legal repository.

**1. Run the command with a document type.** The argument names what you need, and `demand-letter` is another example value.

```
/legal-clinic:draft eviction-answer
```

```
/legal-clinic:draft asylum-declaration
```

**2. Have your case notes or intake summary ready.** They supply the facts. Claude is told to take everything about the clinic itself (practice areas, templates, state, local court, any ingested local rules and supervision style) from `~/.claude/plugins/config/claude-for-legal/legal-clinic/CLAUDE.md`.

**3. Read the fact check.** For each fact that the document needs, the skill has Claude record whether it is in hand and where it comes from: intake, a client document, or still to be obtained. A required fact that is missing is flagged rather than guessed.

**4. Work through the flags.** After matching your request to a template and applying the jurisdiction's formatting, the workflow places `[FACT NEEDED]`, `[VERIFY]` and `[UNCERTAIN]` markers inline in the draft. The output also has a prominent AI-assisted label, a student review checklist and supervision routing.

**5. Confirm the court.** The draft assumes the state, court and local rules in the clinic's CLAUDE.md. The skill warns that caption format, service requirements, page limits, filing windows and substantive rules vary materially between jurisdictions, and even between two courts in one state. If your matter is in a different court or state, check with your supervisor before relying on any format, deadline or argument.